**Deny called on an already-resolved spend limit increase request: same result whether it was approved or denied?**

No. In the Claude Enterprise Spend Limits API, `POST /v1/organizations/spend_limit_increase_requests/{id}/deny` treats the two terminal states differently:

- **Already `denied`:** you get HTTP 200 with the existing resource. The call is idempotent here, so a repeated denial counts as success.
- **Already `approved`:** the endpoint rejects the call.

The difference lets automation tell a retry from a conflicting decision. A 200 on the repeat means the outcome matches what your code wanted. A rejection on an approved request means it was resolved the opposite way, so log it as a conflict and don't keep resending the call. Denying requires an Enterprise Admin API key with `write:spend_limits`.